A platform architect at a publishing house has six specialist AI agents registered for manuscript review. She asks two things: must every manuscript go to all six, and do the agents pass drafts among themselves? Anthropic's "Building Effective AI Agents" guide answers both for its concurrent orchestration pattern, in which several agents run simultaneously on the same task. The agents operate independently and do not hand off results to each other. An individual agent might still invoke additional agents using its own orchestration approach, so her fact-checking agent could call helpers of its own. As for who gets called, the pattern supports two options: deterministic calls to all registered agents, or dynamic selection of agents based on task requirements. She can send every manuscript to all six, or select only the agents that a given manuscript needs.